**Pairing session: getting a workspace header out of a C# Claude client**

Priya and Tomas are wiring the Anthropic C# SDK into a console app that calls the Claude API with an API key. They want each request to carry the HTTP header `anthropic-workspace-id`.

**Tomas:** I exported `ANTHROPIC_WORKSPACE_ID`, so that should be covered.

**Priya:** Not with an API key. Under that kind of authentication, the variable produces no header. We have to supply it ourselves through `ExtraHeaders`, a dictionary of header names and values.

**Tomas:** Then I'll write `new AnthropicClient { ExtraHeaders = ... }`.

**Priya:** The compiler rejects that form. `ExtraHeaders` goes on a `ClientOptions` object, and that object is a constructor argument. Put `using Anthropic.Core;` at the top too.

```csharp
using System.Collections.Generic;
using Anthropic;
using Anthropic.Core;

AnthropicClient client = new(new ClientOptions
{
    ExtraHeaders = new Dictionary<string, string> { ["anthropic-workspace-id"] = "wrkspc_..." },
});
```

**Tomas:** How far does that reach?

**Priya:** Every request that `client` sends has the header.

**Tomas:** Suppose one code path needs different headers. Do I edit this client?

**Priya:** That is the second route, `WithOptions`. You hand it a lambda shaped like `options => options with { ExtraHeaders = ... }`, and it gives back a copy of the client. You call `Messages.Create` on the copy just as you would on the original.

**Tomas:** And the rest of the app, which still holds `client`?

**Priya:** It sees no difference, because `WithOptions` leaves the client it copied untouched. So we have two choices: `ClientOptions.ExtraHeaders` for everything one client sends, and `WithOptions` for a copy with other headers.